Designers who build clickable prototypes in Claude Cowork on a regular basis want their component library and conventions to stay attached to the work. The way to get that is to take the folder on their machine that Cowork reads from, the one containing files such as the flow spec, tokens and design system CSS, and create a Cowork project from it.